A game studio generates character dialogue with Claude and has an alert that fires when token usage drops to zero. The alert goes off regularly, although players are chatting normally, because the newest minutes in the report look empty.

This is reporting delay. In the legacy Usage and Cost API for Claude Console organizations, usage data typically appears within about 30 minutes after an API request completes, and delays can run longer. A time bucket (the fixed `1m`, `1h`, or `1d` interval that usage is aggregated into) may therefore be incomplete or empty if it ended in the last 30 minutes or so. It fills in once its usage arrives.

The studio should treat recent buckets from `/v1/organizations/usage_report/messages` as provisional, evaluate the alert on older ones, and fetch the recent ones again later.